**I sized each Claude API cost lever separately, added them up, and got savings larger than our bill. Where did I go wrong?**

You counted some tokens more than once. Ceilings that claim the same tokens are mutually exclusive. If a document is inlined in your prompt, you can save by caching it or by deleting it, but you can't collect both savings in full.

Fix it in three passes:

1. Compute each lever's savings ceiling unconditionally, as if it were the only change.
2. Rank the levers by those ceilings.
3. Deflate each ceiling by its overlap with the levers ranked above it.

Your separate estimates are the first pass. After ranking and deflation, the shortlist can never sum past the bill.